"AI Fluency for Creative Work," a Claude Academy course for creators, takes one central stance: begin without AI, and let analysis determine whether and how to opt in. The starting place is no AI use at all. From there, learners apply the analytical tools that the course introduces to their own creative practice. That analysis settles two questions, namely whether to use AI and, if the answer is yes, in what way.